Ben administers Claude for Government for a field office and wants to see only sign-ins and role changes. He added `activity_types=user.signed_in` to his request, yet events of every kind keep coming back.

The missing brackets are the cause. The Claude for Government Compliance API, the read-only audit event feed, ignores `activity_types` or `actor_ids` when either is sent without `[]`. The working names are `activity_types[]`, which returns only events of the listed types, and `actor_ids[]`, which returns only events performed by the listed actors. To pass several values, Ben repeats the parameter:

```http
GET https://<claude-for-government-host>/gateway-api/v1/compliance/activities?activity_types[]=user.signed_in&activity_types[]=user.role_changed
x-api-key: <your-compliance-api-key>
```

Narrowing the results to particular administrators works the same way, with one `actor_ids[]` entry for each person.